During a product launch, an app's calls to a Claude model jump within a few seconds and some come back as 429 errors. Its usage is still under both the input tokens per minute (ITPM) and output tokens per minute (OTPM) rate limits, so those limits aren't the cause. The Claude API also restricts how fast an organization's token usage on a model can grow, and even a seconds-long burst can qualify as a sharp increase. That restriction is called a ramp limit.